Disabled security controls, excessive permissions and altered instructions are what an attacker with file system access can achieve by editing an AI agent's configuration files. Configurations become the target when inputs cannot be manipulated directly. Keeping them trustworthy is the job of integrity protections, and returning to a known-good state after a successful attack is the job of recovery capabilities, as set out in Anthropic's guide "Zero Trust for AI agents".